In a warehouse inventory tool, the back-end route that starts sign-in accepts only `POST`. The developer's workaround is a click handler on a link that builds a hidden form and submits it.

The Claude button for Claude Platform OAuth (in beta, subject to change, and possibly unsuitable for production) supports this directly. When a route needs a form submission, a submit button with the `claude-button` class replaces the `<a>` element, inside a form whose action is that route:

```html
<form method="post" action="/auth/claude">
  <button type="submit" class="claude-button">
    <!-- inline Claude logo SVG -->
    Continue with Claude
  </button>
</form>
```

The logo and the words are unchanged, and the same button styles apply. One extra step concerns the Content Security Policy: if it has a `form-action` directive, add `https://auth.claude.com` to it, since the route redirects to that host.